After moving a spreadsheet-formula assistant to a different Claude model, its developer notices that the "quick" versus "careful" toggle now loses cached tool definitions, where before only the chat history was affected.

The reach of a reasoning-setting change in the Claude API's prompt cache depends on the model:

- Changing thinking parameters always invalidates the messages cache. On models that render the thinking configuration ahead of the tools and system prompt, it invalidates the tool and system caches too.
- Changing `output_config.effort` can invalidate the messages cache, and on some models the tool and system caches as well.

One case counts as no change at all: sending the default effort explicitly equals omitting it. If the assistant's code names the default on some requests and leaves the field out on others, that difference doesn't invalidate anything.